The CAGR projection formula in `calculation-standards.md`, the calculation reference of the Pitch Agent plugin's pitch-deck skill in Anthropic's anthropics/financial-services repository, grows a market size forward at a compound annual growth rate (CAGR):

```
Future Value = Present Value × (1 + CAGR)^n
```

Present Value is the current or base-year market size. CAGR is entered as a decimal, so 16.4% becomes 0.164. The exponent n counts the years between base year and target year: 2024→2030 is 6 and 2025→2030 is 5. The worked example confirms that $22.1bn in 2024 at 16.4% reaches $55.0bn in 2030.